**Q: I'd like to compare my old install of the Sentry × Claude Managed Agents example against the code as it stood before Anthropic moved it to claude-quickstarts. How can I still see that version?**

Look at commit `a97b9a2` in anthropics/claude-cookbooks. The last version of the Sentry × Claude Managed Agents code that lived in that repository is at that commit, under `managed_agents/sentry`:

```
https://github.com/anthropics/claude-cookbooks/tree/a97b9a2dc300635f0c26b5e05d0b54bbe0279ee5/managed_agents/sentry
```

The example's current home is `managed-agents/sentry` in anthropics/claude-quickstarts. When comparing the two, expect differences in setup: the newer version defines the vault, environment and agent in `agents/sentry-triage/*.yaml`, and it drops the `COOKBOOK_MODEL` override along with `setup_agent.py`, `update_agent.py` and `agent_config.py`.